Viktor ships small settings changes to his GKE sandbox release every week. He does not want one of those routine upgrades to switch API versions on a day nobody planned for.

It could: the `cma-sandboxes` chart for Claude Managed Agents takes the `v1beta1` Agent Sandbox API at any `helm install` or `helm upgrade` on a cluster that serves it, and the dispatcher (`cma-dispatcher`) takes it when it starts. To choose the moment, Viktor sets `gke.sandboxAPIVersion: v1alpha1` and runs `helm upgrade` before the cluster serves both versions, which begins at 1.36.3-gke.1767000. He removes the setting in the first migration step:

```sh
kubectl -n cma delete sandboxwarmpool cma-sandbox
helm upgrade cma oci://us-docker.pkg.dev/anthropic-public-registry/sandboxes/charts/cma-sandboxes --version <newer version> --namespace cma -f cma-values.yaml --wait
kubectl -n cma rollout restart deployment cma-dispatcher
```

The move must finish before GKE 1.37.2-gke.1325000, which removes `v1alpha1`.